After a `session.status_run_started` webhook arrives, a self-hosted Claude Managed Agents worker should claim the waiting work and then finish polling. Two behaviors make that happen: the poller ends when no items are left, and its polls do not block. In the Python SDK, ending on an empty queue is requested with `drain=True`, and non-blocking polling with `block_ms=None`. TypeScript spells them `drain: true` and `blockMs: null`.

```typescript
client.beta.environments.work.poller({environmentId, environmentKey, blockMs: null, reclaimOlderThanMs: 2000, drain: true, autoStop: false})
```